**Two access mechanisms compared: installation settings and shares**

Ownership decides how access to a plugin is described in the Claude Enterprise Plugins API. Organization-owned plugins hold installation settings, and member-owned plugins hold shares.

| | Installation settings | Shares |
| --- | --- | --- |
| Plugin owner | Organization | Member |
| Audiences | `organization` or a group | `organization`, `rbac_group` or `organization_member` |
| Removable through the API | Yes, with `write:plugins` | No, read-only |

*Settings can be withdrawn.* `DELETE /v1/organizations/plugins/{plugin_id}/installation_settings/{target}` removes the setting of one target, given as the literal `organization` or a group's `rbac_group_` ID. Removal exposes another value. With the `organization` target, the plugin returns to its marketplace's default, reports `organization_installation_preference_inherited` as `true`, and follows that default from then on, with group settings left intact. With a group target, the members land on the organization-wide value or on a setting from another of their groups.

*Shares can only be observed.* `GET /v1/organizations/plugins/{plugin_id}/shares` needs `read:plugins` and lists whom the owner shared the plugin with: every member, a group, or a named member. Results are sorted by `granted_at` descending, and `target_type` filters them. The Python SDK fetches further pages as the loop needs them:

```python
client = anthropic.Anthropic()

shares = client.organization.plugins.shares.list("plugin_01Mr2wP7sU3aJ8vX5cY6nS9t")

for share in shares:
    print(f"plugin_id: {share.plugin_id}")
```

A share in this list is not proof of working access. It takes effect only while that kind of sharing is turned on for the organization in claude.ai.

Both mechanisms are reached with an Enterprise Admin API key. Claude Platform (Claude Console) organizations and organizations with HIPAA readiness enabled cannot use these endpoints.